Two preconditions stand between a developer and any working call to the Claude Tag API, which is in beta. First, the organization must have the API enabled, and it is offered only to Claude Enterprise organizations. Second, the request must opt in to the beta. Missing either one produces `404` across all endpoints, so a developer who sees nothing but that status should confirm the Enterprise status of the organization and look at the outgoing headers. The opt-in is the header `anthropic-beta: experimental-claude-tag-2026-10-21`.